**My skill is marked "Caution." Can I still use it?**

*I uploaded two skills in Claude at work (Enterprise plan). One has a Caution label, and the other shows nothing whatsoever. Which of them works?*

You can use both. These are two outcomes of skill and plugin security scanning, which checks uploads for signs of misusing access. A skill whose scan result is **Pass** simply appears with no message. A skill whose result is **Warning** is marked **Caution** and carries a banner telling you to use it only if you trust the source. The warning doesn't lock the skill; it leaves that judgment to you, so consider where the skill came from before running it.